**Q: I've been assuming the Ravio connector for Claude only reads and adds data, so nothing can get removed through it. Am I right?**

No. The Ravio MCP, which connects Claude to Ravio's compensation data and to your own pay and salary bands, includes tools that delete. Its listing in the Claude marketplace names four of them: `delete_band_group`, `delete_band_location`, `delete_bands` and `delete_scenario`. The last one has a counterpart, `create_scenario`, so scenarios can be both created and deleted through the connector, and modeling band scenarios is one of the uses that Ravio describes. The band deletion tools likewise sit beside the creation tools `create_band_group`, `create_band_location` and `create_bands_from_market`.